**How the body of a Skill reaches Claude**

Instructions and supporting files stay on the filesystem until a task calls for them, and Claude then fetches them with bash Read tools. This applies to `SKILL.md` and to anything else bundled in an Agent Skill. Before that moment, Claude's system prompt holds just a short identifier and summary per Skill, placed there at startup. These are the `name` and `description` values taken from each Skill's YAML frontmatter.